Hostinger Connector, the Claude marketplace plugin for managing Hostinger services from Claude Code, supports two ways to authenticate. The user can sign in through the browser with OAuth the first time the plugin is used. As an alternative, the user can set a token named `HOSTINGER_API_TOKEN`, which is obtained from hPanel.